The endpoints `/v1/agents`, `/v1/sessions` and `/v1/environments` all carry the data handling status of Claude Managed Agents, a beta product. That status has two parts. First, Managed Agents is not eligible for HIPAA. Second, it is not eligible for zero data retention (ZDR), with an exception for self-hosted Managed Agents under Legacy ZDR. Both parts apply to each of the three endpoints.